`my-plugin` is an example Claude Code plugin with a manifest, a skill, an agent, hooks, and an MCP server:

```
my-plugin/
  .claude-plugin/plugin.json
  skills/review/SKILL.md
  agents/reviewer.md
  hooks/hooks.json
  .mcp.json
```

Once the plugin loads, `.claude-plugin/plugin.json` sets its name, `my-plugin`. `skills/review/SKILL.md` runs as `/my-plugin:review`. `agents/reviewer.md` is a subagent Claude can delegate to. `hooks/hooks.json` holds hooks that run on lifecycle events, and `.mcp.json` adds an MCP server that gives Claude tools.